**CLAUDE.md and the definition of "done"**

CLAUDE.md, the file that holds instructions for Claude, is where verification becomes part of "done" in Claude Academy's AI-native SDLC playbook. The playbook's example instruction reads:

```markdown
Run the tests before reporting a task complete, and show the output.
```

The line asks for two things. Claude is to run the tests ahead of any report of completion, and it is to display the output of that run.